`output_config.effort` controls thinking depth on Claude Opus 5.6, Claude Sonnet 5.6 and Claude Opus 5.5, and on these models it defaults to `medium`. All three return a 400 on the Claude API for `thinking: {type: "disabled"}` or `budget_tokens`, with the message `"thinking.type.disabled" is not supported for this model`. Omit `thinking` and set the effort level, as this request fragment does:

```json
{"output_config": {"effort": "high"}}
```